**Q: Planning a recipe assistant on the Claude API. The prompt has three parts, and only the middle one (the user's pantry list) changes. Will the top and bottom parts both come from the prompt cache?**

Only the top part can. Claude prompt caching is a prefix match: it reuses a prompt from the beginning up to the point where something differs. Once the pantry list changes, everything after it is invalidated, including a bottom section whose text is identical to last time.

Since you are still planning, build the prompt code around that constraint now. Move the fixed bottom section above the pantry list, so that all unchanging text forms one continuous opening and the part that varies comes last.